The Zoom plugin's Marketplace Publishing & ISV Guide, found in Anthropic's knowledge-work-plugins GitHub repository, says that every OAuth scope an app requests needs a clear user-facing description in the Zoom Marketplace. A scope is a named permission that the app asks for. The guide gives three example descriptions:

- `meeting:read`: "View your meetings"
- `meeting:write`: "Create and update meetings on your behalf"
- `recording:read`: "Access your meeting recordings"